**Whether a computer use integration has to change depends on the platform**

On Amazon Bedrock, a computer use agent can keep `computer_20251124` with Claude Fable 5.2 or Claude Mythos 5.2; InvokeModel API callers put `computer-use-2025-11-24` in the body's `anthropic_beta` array. Anywhere else, Claude Fable 5.2 answers that tool type with a 400 error. The fix has four parts: remove the beta header, omit `name`, omit the display dimensions and rework the agent loop, all around a `tools` entry for the replacement toolset, `computer_toolset_20260801`.